A C# service behind a document-translation product checks a single approval flag before treating a client's own bucket as usable. The dashboard says the client is approved, yet a support engineer finds that the bucket capability is reported as off.

Both readings can be true. Under Enterprise Frontier Safeguards (EFS) on Claude Platform, a feature can become `inactive` while the overall `programs.efs.status` (`Programs.Efs.Status` in C# and Go) stays `active`. Retrieving the user profile with `GET /v1/user_profiles/{id}` could show this in `programs.efs`:

```json
{
  "status": "active",
  "features": {
    "data_retention_exemption": { "status": "active" },
    "cmek": { "status": "active" },
    "storage": { "status": "inactive" },
    "human_review_exemption": { "status": "active" }
  }
}
```

The service should check the feature it depends on. Here that is `storage`, which lets the customer's traffic use a bucket that the platform or the customer holds.